Which client is asking your server for access when a user signs up with Claude (a Beta Service) from your connector? In the request triggered by **Continue with Claude**, it's Claude, so the URL identifies Claude as your server knows it, and your own OAuth app's client ID isn't the value sent:

```text
https://auth.example.com/authorize?response_type=code&client_id=CLAUDE_CLIENT_ID&...&idp_hint=claude
```

The browser arrives at your authorization endpoint with that identifier, written above as `CLAUDE_CLIENT_ID`, in the `client_id` parameter.